Default-workspace CMEK is a pitfall for organizations on Claude Platform that use legacy zero data retention (Legacy ZDR). Attaching a customer-managed encryption key (CMEK) to the default workspace means retention there can't be turned off. That restriction extends to requests from people who didn't choose a workspace. A Legacy ZDR organization can use CMEK in a workspace it switches to Standard data retention while its other workspaces keep Legacy ZDR.